**Q: Got `schema_enforcement_failed` with some tool calls still in the response. Run them and carry on?**

No. Throw the whole response away. On Claude models later than Claude 5.5, `stop_reason: "schema_enforcement_failed"` marks a structured outputs response that didn't match your schema, and discarding it is the first recovery step on the Claude API.

Discarding has two parts. First, execute none of the tool calls in that response, including any that are still present in `content`. Second, don't append the response to your conversation history, so the messages that you send next don't include it. Once the response is dropped, the next step is to send the request again from your own code.